# Worked example: tailoring Claude's Finance plugin

A controller wants Anthropic's pre-built Finance plugin, a bundle of skills and connectors for finance work in Claude, to produce output that her team would recognize as its own. She gives Claude three kinds of input during a customize session.

**Tools.** The stock skills speak only of "the data warehouse." She says that hers is Snowflake, and that name lets Claude map the skill to the right connector, so `/variance-analysis` queries Snowflake without asking where the data lives. An ERP can fill the same slot. Had she named a connector that was not enabled yet, Claude would have listed it for her to connect later.

**How the team works.** She shares what a new teammate would need: the chart of accounts, the materiality thresholds, and the close calendar.

**Reference documents.** She points Claude at last period's close package and the team's memo template. Claude reads both and writes the relevant patterns into the skills, so that later output follows those formats.

After she saves the plugin, `/variance-analysis` decomposes variances by her team's drivers and flags whatever crosses her thresholds, and `/reconciliation` produces workpapers in her team's format.

On the first run she notices that a workpaper lacks a step that her team expects. She describes the step in the same session and adds:

```
add this to the plugin so it's right next time
```

Claude updates the skill, and she saves the plugin again, which is required for the change to be kept. Later edits work the same way as the original customization: she opens a session with the plugin and tells Claude what to change.